**Which version and beta headers go with archiving a memory store**

Someone assembling a call to archive a Claude API memory store, an irreversible beta operation on a container of agent memories, will want the right header values. Example requests on all three shown platforms (the Claude API directly, Claude Platform on AWS, and Anthropic-managed Google Cloud) agree on them. The version is `2026-10-21`, sent as `anthropic-version: 2026-10-21`, and the beta is named in the header `anthropic-beta: agent-memory-2026-07-22`.